**Sending Claude Desktop's own Git operations through a proxy**

An administrator who wants the app's own Git fetches and pushes for local Code sessions to pass through a chosen proxy needs Claude Desktop on 3P at version 20.24353.0 or later. From that release, such operations over HTTP or HTTPS use the proxy pinned with `egressProxyUrl` or `egressProxyPacUrl`. One setting outranks the pin: Claude Code managed settings win over either key.